**I assume zoom is something I have to switch on myself in `computer_toolset_20260801`. Correct?**

That assumption is mistaken. In `computer_toolset_20260801`, the toolset version that Anthropic released when the computer use tool came out of beta, zoom is on by default, so nothing needs to be enabled to get it. Configuration of the toolset is handled per member: Anthropic's changelog on claude.com says each member of the toolset can be configured through `configs`. You start with zoom already active, and `configs` is where you adjust an individual member of the computer use toolset.